A general counsel at a small manufacturer is tired of contract notes that say a clause looks risky and stop there, leaving her to draft the fix and decide who needs to hear about it. The vendor-agreement-review skill, part of the commercial-legal plugin in Anthropic's anthropics/claude-for-legal repository, defines its output to close that gap. It produces a review memo that "the lawyer can act on in one pass." Every issue in the memo has a severity, a business-impact explanation, a proposed fix and, if one is needed, an escalation call. For the fix, the skill asks for specific redline language, meaning actual replacement wording for the contract, and it rejects a vague "consider revising." The memo remains a draft for attorney review, as the plugin's README says of all its outputs.